# Troubleshooting Claude Code: answers that miss the mark

**Symptom: Claude is slow to find the code behind an error.**
Look at how the error was described. A summary leaves out what Claude needs for locating the fault: the exact filename, the line number and the message text. Paste the whole stack trace verbatim and ask again.

**Symptom: the first answer is mostly right, with one thing wrong.**
Rewriting the entire request is unnecessary. Tell Claude what the problem is, as you would tell a teammate whose change you are reviewing. If the fix altered a function's signature, reply with:

```text
That changes the public API; keep the signature the same.
```

Claude keeps everything else and changes only the point you raised.

**Symptom: the session has run long and covers several unrelated jobs.**
Long sessions pile up noise. The recommended habit is to give each task its own conversation. When you finish "fix the login bug" and turn to "refactor the billing module," clear the conversation before you begin:

```text
/clear
```

**Symptom: Claude does not follow a convention you thought it knew.**
Claude Code takes project conventions from `CLAUDE.md`, the markdown file it reads at session start. To see what memory Claude is using, run:

```text
/memory
```

If the rule is absent, that explains the behavior, and a mistake that has happened twice is the signal to add one line for it. If you edited `CLAUDE.md` during the session, note that the file is not re-read from disk on each turn. The edit is picked up the next time you run `/compact` or open the file through `/memory`, and otherwise in your next session.